Inside a mushroom foraging journal app, a hand-written Java block checks each reply from Claude Fable 5.2 (`claude-fable-5-2`) and, when the request was declined, resends it to a second model. The developer would like to delete that block while still choosing the second model.

Server-side refusal fallbacks, a beta feature of the Claude API, do the handoff on the server. They are opt-in. In the Claude Java SDK they are set on the beta `MessageCreateParams.builder()` from `com.anthropic.models.beta.messages`, used with `client.beta().messages()`. Calling `.fallbacksDefault()` together with `.addBeta(AnthropicBeta.SERVER_SIDE_FALLBACK_2026_07_01)` turns them on. To name the models explicitly, use `.fallbacksOfFallbackParams(...)` with a list of `BetaFallbackParam` items:

```java
MessageCreateParams params = MessageCreateParams.builder()
    .model("claude-fable-5-2")
    .maxTokens(16000L)
    .addBeta(AnthropicBeta.SERVER_SIDE_FALLBACK_2026_07_01)
    .fallbacksOfFallbackParams(List.of(
        BetaFallbackParam.builder().model(Model.CLAUDE_OPUS_4_8).build()))
    .addUserMessage(journalEntry)
    .build();
```